A request from Claude to bare `example.com` is left unmatched by a Claude Tag credential whose only host entry is `*.example.com`. That pattern reaches every host underneath the domain, at whatever depth, but excludes the domain itself. Going the other way, writing out a full name like `api.example.com` confines the match to that one host. Both forms are entries in the `allowed_hosts` list of a Bundle credential, set through the beta Claude Tag API for Claude Enterprise organizations.